A meal-kit company's dietary assistant moved its conversations to Claude Sonnet 5.6 and immediately got a 400 error, though the messages were unchanged. The shared request builder still set `thinking: {"type": "enabled"}` from the previous model.

Models with preserved thinking reject that type. On the Claude API they are Claude Fable 5.2 and 5.1, Claude Mythos 5.2 and 5.1, Claude Opus 5.6 and 5.5, Claude Sonnet 5.6 and 5.5, and Claude Haiku 5.5. Preserved thinking decides which resent reasoning blocks such a model can use. Send the adaptive type instead:

```text
thinking: {"type": "adaptive"}
```

Leaving `thinking` out of the request also gives adaptive thinking on these models. If other code paths set `"disabled"` or `"between_tools"`, confirm that the new model accepts that type before switching, since an unaccepted thinking type causes a 400 error.